`threads-discovery-sources` explains where users discovered Threads content. The skill has a condition: it applies when native Insights, the analytics view of Threads itself, shows a source breakdown. It is one of six skills in Threads Insights - Automations.app, a plugin made by Automations.app and listed in the Claude marketplace under Marketing and Websites.